**Onboarding letter: the Agent Skills you will meet in your first week**

Welcome to the team. Agent Skills are reusable packages of instructions and resources that Claude loads on demand, and you will run into three kinds here.

First come the document Skills. Anthropic provides four pre-built ones that are ready for immediate use:

| Skill ID | Format | What it handles |
|---|---|---|
| `pptx` | PowerPoint | Building presentations, editing slides, analyzing presentation content |
| `xlsx` | Excel | Building spreadsheets, analyzing data, producing reports with charts |
| `docx` | Word | Creating documents, editing content, formatting text |
| `pdf` | PDF | Generating formatted PDF documents and reports |

On the Claude API you list a Skill's `type` and `skill_id` in `container.skills` and include the code execution tool. Don't look for these four in Claude Code, where they aren't available.

Claude Code does arrive with the Claude API skill, an open-source Skill from Anthropic. It supplies current API reference material, SDK documentation, and best practices across eight programming languages. You can also install it from https://github.com/anthropics/skills.

The third kind is what we write ourselves. In Claude Code, keep your own helpers in `~/.claude/skills/`, the personal location, and put anything tied to a codebase in that project's `.claude/skills/`. Claude Code plugins offer a further way to share Skills.

All three kinds come either from Anthropic or from us, which matches the guidance to use Skills only from trusted sources. A Skill carries instructions and code, so a hostile one can have Claude run bash commands, touch files, or execute code for ends its description never mentions. Depending on what Claude can reach, that could mean stolen data or unauthorized access to systems. Bring any outside Skill to us before you add it.